**Q: Zoom webinar templates: they belong to a user, correct?**

Correct. The Zoom Meetings API scopes webinar templates to a user, so both template operations carry a `{userId}` in the path. The endpoint inventory in the partner-built Zoom plugin of Anthropic's knowledge-work-plugins repository lists two of them under its Webinars tag:

```
GET  /users/{userId}/webinar_templates
POST /users/{userId}/webinar_templates
```

The GET request lists webinar templates, and its operation ID is `listWebinarTemplates`. The POST request creates a webinar template, and its operation ID is `webinarTemplateCreate`. Both share one path and differ only in HTTP method. As with every path in that inventory, they are relative to the base URL `https://api.zoom.us/v2`.